An orchestration mode (standing permission for multiagent fan-out across a session) is assembled by the developer, since the Claude API offers no parameter for it. It has three documented parts:

1. An effort level on each request, such as `xhigh`.
2. A mid-conversation system message telling the model that the mode is active, on a model and platform that support such messages.
3. An orchestration tool whose description grants standing consent to author and run workflows without asking first.